**Fixing `Request is prohibited by organization's policy` in Claude Tag**

When Claude's BigQuery queries in Claude Tag come back with `Request is prohibited by organization's policy`, and the error details carry a `vpcServiceControlsUniqueIdentifier`, look at where the data's Google Cloud project sits. This failure occurs when that project is inside a VPC Service Controls perimeter. The remedy for the Claude Tag BigQuery connector is a perimeter ingress rule admitting the service account that was created for Claude.